**Sorting fallbacks by the kind of refusal**

An engineer notices that some calls to `claude-sonnet-5-5` are being answered by another model and wants to group them by cause. The calls use server-side fallback, the beta in which the Claude API responds to a safety classifier's refusal by retrying on a different model. Knowing which models ran isn't enough here, since that list (`usage.iterations`) covers the order of attempts. The category of every refusal along the way comes from the `fallback` blocks in the response.